**Reading the response after creating a Workspace**

After a successful `POST /v1/organizations/workspaces` call to the Claude API, the response identifies the new Workspace through `id` and `name` and dates it with `created_at`, in RFC 3339 format. Archive status appears in `archived_at`, which holds an RFC 3339 datetime or `null` for a Workspace that isn't archived. Encryption details sit in `compartment_id` and `external_key_id`, geo settings in `data_residency`, and the Console color and labels in `display_color` and `tags`. A `null` in `user_profile_id` means no user profile is attached. With `type` fixed at `"workspace"`, this structure is the Workspace object.